**How the leaf format evolves without disturbing history**

Hashes already committed to the beta Access Transparency transparency log stay as they are, because existing leaves (event entries) never re-hash. Additions arrive another way: new fields, new event types, and rule changes all come under a fresh identifier at the start of the entry. A program reading raw entries from the Claude Compliance API, such as those in an entry bundle, refuses an identifier it does not recognize, and refuses any `type` besides `anthropic_access` or `cmek_preserve`. The identifier is the version byte.